Every PDF request in a Claude batch needs a label and a complete set of message settings. The label goes in `custom_id`. The model, the output token limit and the conversation go together under `params` as `model`, `max_tokens` and `messages`, so these settings are stated per request. With the Python SDK, a list of such entries is submitted to the Message Batches API through `client.messages.batches.create(requests=[...])`.

```python
import anthropic
import base64

with open("document.pdf", "rb") as f:
    pdf_data = base64.standard_b64encode(f.read()).decode("utf-8")

entry = {
    "custom_id": "report-summary",
    "params": {
        "model": "claude-opus-5-6",
        "max_tokens": 1024,
        "messages": [
            {
                "role": "user",
                "content": [
                    {
                        "type": "document",
                        "source": {
                            "type": "base64",
                            "media_type": "application/pdf",
                            "data": pdf_data,
                        },
                    },
                    {"type": "text", "text": "Summarize this report."},
                ],
            }
        ],
    },
}

client = anthropic.Anthropic()
message_batch = client.messages.batches.create(requests=[entry])
print(message_batch)
```